**`claude://claude.ai/new`**

`claude://claude.ai/new` is the deep link that opens a new chat in Claude Desktop on macOS, Windows, and Linux. It takes one parameter, `q`, which is optional. When `q` is present, its text is prefilled in the prompt field so that the user can review it and send it.

```
claude://claude.ai/new
claude://claude.ai/new?q=Summarize%20this%20week%27s%20release%20notes
```

The first form simply starts a chat, while the second fills in "Summarize this week's release notes". The value of `q` must be URL-encoded and is truncated to roughly 14,000 characters.